A colleague's AWS example was the starting point when a developer at a language-exchange app set up secret storage on Google Cloud for a self-hosted Claude Managed Agents server. The copied block still said `region`, with nothing to show which project should hold the vault credentials of the partner-matching agent.

Each cloud store has one location setting that applies only to it and is required there:

- `secret_store.project`, for `gcp_secret_manager`, is the ID of the Google Cloud project that holds the secrets.
- `secret_store.region`, for `aws_secrets_manager`, is the AWS Region that holds the secrets.
- `secret_store.vault_url`, for `azure_key_vault`, is the key vault's URL, such as `https://my-vault.vault.azure.net`.

The developer replaces `region` with `project`:

```yaml
secret_store:
  type: gcp_secret_manager
  prefix: matching_
  project: langswap-prod
```